During a traffic spike, a customer-support bot for an electronics retailer starts showing refusals that a second model normally picks up. Nothing in the bot's code has changed since the quiet morning hours.

The bot relies on server-side fallback, a beta feature of the Claude API enabled with the `server-side-fallback-2026-07-01` header, in which the API retries a refused request on another model. When a refusal comes back anyway, the developer should read `stop_details` and `usage.iterations` and check whether `recommended_model` names a model. If it does, that model was rate limited or overloaded, which is why the refusal was returned.

There are two remedies. The bot can send the request directly to the model named in `recommended_model`, or the team can raise that model's rate limits.